# `block-rm.ps1`

`.claude/hooks/block-rm.ps1` is an example PowerShell script for a Claude Code `PreToolUse` hook on Windows. It reads JSON from stdin, takes `$callInput.tool_input.command`, and tests it against a pattern. A match sends a `hookSpecificOutput` hashtable through `ConvertTo-Json` to deny the call, and any other command ends in `exit 0` with no decision.

```powershell
$callInput = $null
try { $callInput = [Console]::In.ReadToEnd() | ConvertFrom-Json -ErrorAction Stop } catch {}
if ($null -eq $callInput) {
  '{"hookSpecificOutput": {"hookEventName": "PreToolUse", "permissionDecision": "deny", "permissionDecisionReason": "Hook could not read its input"}}'
  exit 0
}

$command = $callInput.tool_input.command

if ($command -match 'rm -rf|Remove-Item.*-Recurse') {
  @{
    hookSpecificOutput = @{
      hookEventName = "PreToolUse"
      permissionDecision = "deny"
      permissionDecisionReason = "Destructive command blocked by hook"
    }
  } | ConvertTo-Json
} else {
  exit 0
}
```